**`claude_desktop_extensions_blocked`: reading `previous_value`**

`claude_desktop_extensions_blocked` (object name `ClaudeDesktopExtensionsBlocked`) is an update type in the Compliance API activity feed, `GET /v1/compliance/activities`. It concerns the Claude Desktop option "Block all desktop extensions", which blocks every desktop extension, even those on the organization's desktop extension allowlist. Its `previous_value` is an optional boolean or null describing the state just before the change. True means the option was chosen. Both false and null mean that it was not chosen.